In `error` mode, the Claude Messages API rejects a request whose replayed thinking block fails the preserved-thinking prefix check. The mode is set through `thinking.block_binding.prefix_mismatch_behavior: "error"` with the beta header `thinking-binding-controls-2026-08-01`, on models such as Claude Fable 5.2 and Claude Haiku 5.5. The 400 comes before any output is produced. Sending the same request body again gives the same failure, since the body still holds a block that does not match the history before it.